A company buys Claude access from a platform, uses part of it in-house, and passes the rest on to its own customers. Only the in-house share can get Enterprise Frontier Safeguards (EFS) through the platform's onboarding steps. If the company is eligible and wants EFS, it identifies its internal requests for the platform. Any question about covering the company's own customers goes from the platform to its Anthropic account team.